A Zoom Video SDK token request can adjust two things beyond the session and display name: the role or permissions expressed in the token claims, and the token's lifetime. The lifetime, or TTL, may be overridden only inside the policy window. In the Zoom plugin's Video SDK Token Contract Test Spec, these adjustments correspond to two optional contract inputs, `roleType` for role and permission shaping and `expirationSeconds` for the TTL override.